**Choosing a script to build the hill-climbing report**

File presence decides how the HTML report gets built in `/claude-api hillclimb`, the claude-api skill's loop for improving a Claude app against a fixed eval. Resolve paths from the skill's base directory and use either `bun` or `node` as the runtime. If the full viewer exists there, run it: `shared/evals/report/build-report.mjs`. Otherwise fall back to the lite builder, `shared/evals/report/build-report-lite.mjs`, passing it the flow directory that holds the run's results:

```
bun shared/evals/report/build-report-lite.mjs .claude/hillclimb/<flow>/
```